**Could you show me what a well-written skill description looks like?**

The skill-creator skill in Anthropic's financial-services repository gives this example for the `description` field in a `docx` skill's SKILL.md frontmatter:

"Comprehensive document creation, editing, and analysis with support for tracked changes, comments, formatting preservation, and text extraction. Use when Claude needs to work with professional documents (.docx files) for: (1) Creating new documents, (2) Modifying or editing content, (3) Working with tracked changes, (4) Adding comments, or any other document tasks"

The first sentence states what the skill does. The "Use when" clause then lists numbered triggers, covering the contexts in which Claude should use the skill.